# Decision guide: a skill for the whole Claude organization or for one group?

Owners of a Claude organization have two ways to distribute skills, and the audience decides which one fits.

**Everyone should have the skill.** Provision it through **Organization settings > Plugins & skills**. This route always reaches the entire organization. The skill is switched on by default for every member, and each member may toggle it off individually. It also loads in Claude Code for people who sign in with their Claude account. An organization that wants to stop skills from syncing to Claude Code sets `syncClaudeAiSkills` to `false` in Claude Code managed settings.

**Only some people should have the skill.** This route is for Enterprise plans. Bundle the skills into a plugin, then assign the plugin to a group. Members of the group see the skills, and members outside it don't. Suppose the marketing team relies on 10 skills: adding them to a plugin and assigning it to the marketing group delivers those skills to that group alone.

**Where group-scoped skills appear.** Skills delivered to a group through a plugin are present in three places:

- Chat, both on the web and in the "Chat" tab of Claude Desktop
- Claude Cowork
- Claude Code in the terminal, for users who sign in with their Claude account

If group targeting already exists for Cowork, it carries over to chat, and no extra steps are required.